**Sweep settings and caching in the removal check**

Sweep settings, in a measured latency search on a Claude API workload, are model, effort, thinking and fast mode. Any of them that a chosen result changed from the baseline (the current setup) is treated as a kept change and faces the removal check, in which each kept change is taken away once to measure its effect. Removing such a setting means restoring the baseline's value for it. Caching gets no exemption either: it is removed once along with the rest.